**`BetaManagedAgentsVault` fields**

`BetaManagedAgentsVault` is the object that `POST /v1/vaults` returns in the Claude API's Managed Agents beta. It describes a vault, which stores credentials for agents during sessions, through seven fields: `type` (always `"vault"`), `id`, `archived_at`, `created_at`, `display_name`, `metadata` and `updated_at`.

```json
{
  "id": "vlt_011CZkZDLs7fYzm1hXNPeRjv",
  "archived_at": null,
  "created_at": "2026-03-15T10:00:00Z",
  "display_name": "Example vault",
  "metadata": {
    "environment": "production"
  },
  "type": "vault",
  "updated_at": "2026-03-15T10:00:00Z"
}
```